`m.capabilities and` and `or 0` are two small guards in a defensive Python filter over `client.models.list()`, the Claude Models API call that returns all models. The first skips models that have no capability data, since `capabilities` can be `None`. The second substitutes zero for an empty `max_input_tokens`, the context window field, so that the comparison does not fail. Here `client` is an Anthropic Python SDK client instance.

```python
[m for m in client.models.list()
 if m.capabilities and m.capabilities.thinking.types.adaptive.supported
 and (m.max_input_tokens or 0) >= 200_000]
```